After copying OAuth renewal settings from a partner's onboarding email, an integration engineer at a travel startup wants to check that he stored the right client and the right renewal address for his agent's MCP connection.

The Claude API's Managed Agents beta echoes those settings. When POST `/v1/vaults/{vault_id}/credentials` creates an `mcp_oauth` vault credential, the returned `auth` object includes a `refresh` object if the credential supports token refresh. It contains `client_id` (the OAuth client ID used when refreshing the access token), `token_endpoint` (the URL used for the refresh) and `token_endpoint_auth` (how the client authenticates there). Two fields are optional: `resource`, the OAuth resource indicator, and `scope`, the OAuth scope for the refresh request.

He can compare each of these with the email. The refresh token is not among the returned fields. The `client_id` can't be changed after the credential is created.